Claude 4 System Card is an entry on the Model cards page of the Claude Platform documentation, and it provides detailed documentation of the Claude 4 models. The title names the Claude 4 models as a group, without a family name such as Opus or Sonnet. Readers can open it at https://www.anthropic.com/claude-4-system-card.